**A cap on how quickly Claude API usage can grow**

How quickly an organization may increase the tokens it uses on a given model is capped on the Claude API. Anthropic calls these caps ramp limits, and what they govern is the speed of growth in usage. The company announced their enforcement in a changelog entry that presented them as still rolling out to organizations using the API. That entry is titled "Claude API adds ramp limits."